**`agent.tools` and `agent.mcp_servers` edits stay inside the session**

`agent.tools` and `agent.mcp_servers` are the parts of a Claude Managed Agents session (beta) that can be edited mid-session, while it is `idle` and has no open workflow run. Such an edit creates no new agent version and requires none. Its reach ends at that session: the agent the session was built from never receives it. This holds for every setting the edit can carry, including tool permission policies and per-tool web settings such as domain filters.